A 6-8K word markdown (.md) document on a company's business, management and industry can be requested with no more input than the company's name or ticker. That research document is the sole deliverable of Company Research, which is Task 1 in the five-task workflow of initiating-coverage, the skill for equity research initiation reports published in the anthropics/financial-services GitHub repository.